**When an agent should reflect on one result before calling the next tool**

Multi-step work often needs a pause for judgment after a tool returns, and a follow-up message from the user may depend on conclusions reached earlier. Claude can cover both needs when an agent combines tool use with thinking on the Claude API: reasoning happens between tool calls and carries over into later turns. The application returns each assistant turn as received, including `thinking` and `redacted_thinking` blocks, because a modified block triggers a 400 error. Anthropic demonstrates the pattern with a small inventory agent, in an example titled "Build an agent that thinks across tool calls."